No Anthropic API key is involved when you register an OpenTelemetry destination for Claude on Google Cloud (Anthropic managed). The header keeps the same Bearer shape used on `api.anthropic.com`, but the token is a Google access token, fetched at call time by shell command substitution. The command that prints it is `gcloud auth application-default print-access-token`, so the curl line for the request to `claude.googleapis.com` reads:

```bash
-H "Authorization: Bearer $(gcloud auth application-default print-access-token)"
```